**Q: My MCP server is running. How does my app's code actually talk to it?**

Through an MCP client. In a Model Context Protocol (MCP) application, the client is the piece that lets your application code communicate with an MCP server and use the functionality that the server offers. It works as the bridge between two sides: your application logic on one, the server on the other. When your code needs to know which tools the server has, or needs one of those tools executed, it asks the client, and the client carries the request over its connection to the server. Once the server works, the client is the next thing your application needs in order to reach it.